To turn a week of alerts and pages into a handoff for the next on-call engineer, a Claude Cowork user runs `/standup`. To turn a finished sprint cycle and the team channel's conversation into a retro draft, the skill to run is `/tech-debt`. The names don't spell out these roles: in the sprint retro workflow the retrospective comes from `/tech-debt` and the handoff comes from `/standup`. The Engineering plugin supplies the pair.